When an RBAC Group's Claude Code managed settings are deleted, the group is taken out of the organization's RBAC Group order (`rbac_group_order`) as part of the same call, so no separate change to the order is needed for that. The request that does both is the `DELETE` method on the group's path in the beta Claude Code Managed Settings API:

```
DELETE /v1/organizations/claude_code/managed_settings/rbac_groups/{rbac_group_id}
```